**Arguments of `client.beta.sessions.threads.events.stream`**

The `client.beta.sessions.threads.events.stream` method in the Python SDK takes the thread ID first, the session as `session_id=`, and `event_deltas=["agent.message"]` to preview a subagent's text in Claude Managed Agents (beta). Each `event_delta` exposes its fragment at `event.delta.content.text`. The buffered `agent.message` is authoritative, so its text blocks in `event.content` are rendered when it arrives.

```python
with client.beta.sessions.threads.events.stream(
    child_thread.id,
    session_id=session.id,
    event_deltas=["agent.message"],
) as stream:
    for event in stream:
        match event.type:
            case "event_delta":
                print(event.delta.content.text, end="")
            case "agent.message":
                print()
                for block in event.content:
                    if block.type == "text":
                        print(block.text, end="")
                print()
            case "session.thread_status_idle":
                break
```